An engineer who deploys two MCP tunnels for a Claude Enterprise organization cannot share tokens between them, because each token works for one tunnel only. To get the tokens, the engineer goes to someone who holds the Owner or Primary Owner role. That Owner creates them in claude.ai and chooses how long each one lasts. This applies to both token types of a tunnel: the connect token and the setup token.